Ten chapters into a bedtime-story app's saga, a parent toggled "end every chapter with the characters falling asleep", which the app appended as a `role: "system"` message. After the early chapters were condensed, that rule was no longer in force.

This is how on-demand compaction on the Claude API (beta `compact-2026-09-04`) treats such messages. Text instructions in `role: "system"` messages inside the summarized range stop applying at adoption, meaning the first request that puts the `compaction` block in place of those messages. The app re-declares the rule on that same request, directly after its new `user` turn:

```python
messages = [
    {"role": "assistant", "content": [compaction_block]},
    *kept_turns,
    new_user_turn,
    restated_rule,  # role: "system"
]
```

The restated message then stays in that position on later requests.